**Limiting where pages load from and send to**

Viktor, a network administrator, restricted the sites that Claude can open, then saw those pages exchanging data with hosts he never listed.

In Claude Desktop on third-party (3P), version 20.3155.0 or later, built-in browser pages can load from and send data to any site that `builtinBrowserBlockedDomains` doesn't list. To limit both, Viktor names hosts in `allowedEgressHosts`. In every case, that opens each listed host to Claude's shell commands and Web Fetch.

The effect depends on `builtinBrowserDefaultDomainPolicy`. Under `block` in version 20.12914.0 or later, sites in `builtinBrowserAllowedDomains` also stay open for loading and sending. Under `allow`, and under `block` in earlier versions, the egress list also limits the sites that Claude can open.

The app doesn't check some connections that scripts open, so Viktor enforces the limit at his firewall or proxy too. A Claude apps gateway and versions before 19.28495.0 need the earlier name, `coworkEgressAllowedHosts`.